Marco has a synthesized voice ready and a Zoom Video SDK session running on Windows, but he cannot picture the steps between his sound and the other people's speakers.

The Send Raw Audio example in the Zoom plugin, in Anthropic's knowledge-work-plugins repository, lays out the audio injection flow in order. It begins with an audio source, which can be a file, text-to-speech (TTS) or generated sound. That audio is put into PCM format, 16-bit at 32000 Hz. Next comes `IZoomVideoSDKVirtualAudioMic::onMicInitialize()`, the callback in which his virtual microphone receives an `IZoomVideoSDKAudioSender` pointer. His code then passes the audio to `IZoomVideoSDKAudioSender::send()`, and at the end of the chain participants hear the custom audio.

So Marco's work is to convert his voice output to that PCM format, keep the sender he receives, and call `send()` with the samples.